Sending a message from a Zoom chatbot, as shown in the example of the partner-built Zoom plugin for Claude (anthropics/knowledge-work-plugins), means a POST to https://api.zoom.us/v2/im/chat/messages with an `Authorization: Bearer` header carrying the access token. Four fields make up the JSON body: the bot's own JID (an address-style identifier), the recipient's JID, the account ID and the message content.

```javascript
const body = {
  robot_jid: process.env.ZOOM_BOT_JID,
  to_jid: toJid,
  account_id: accountId,
  content: content
};
```

The request is wrapped in the function `sendChatbotMessage` in `utils/chatbot.js`.